**Should I create a new BetaFallbackState for each message?**

*I set up the refusal-fallback middleware in the Anthropic Python SDK for Claude Fable 5, and I've been making a fresh state object inside my chat loop. Seemed cleaner.*

Move it outside the loop. `BetaFallbackState` is where the middleware records which model accepted the request, and reusing it across turns is what keeps follow-up turns pinned to that model, such as Opus 4.8 after a Fable 5 refusal.

```python
from anthropic import Anthropic, BetaFallbackState, BetaRefusalFallbackMiddleware

client = Anthropic(
    middleware=[BetaRefusalFallbackMiddleware([{"model": "claude-opus-4-8"}])],
)
state = BetaFallbackState()  # create once

messages = []
for user_text in ["Hello, Claude", "Tell me more"]:
    messages.append({"role": "user", "content": user_text})
    with state:
        message = client.beta.messages.create(
            model="claude-fable-5",
            max_tokens=1024,
            messages=messages,
        )
    messages.append({"role": "assistant", "content": message.content})
```